**Cancelling a gifted Claude plan**

A gifted Claude plan that is cancelled stays active until the gift's end date, and after that date the account moves to the Free plan. Resubscribing before the gift runs out doesn't change the date on which the gift ends. One consequence of the cancellation remains, though: the paid plan that the person had before receiving the gift won't restart.